After every change, Priya, a backend developer, rereads her diff four times: once for logic she could have reused, once for sloppy code, once for wasteful code, and once against the team's rules. The ritual takes longer than the change itself.

Claude Code ships with a bundled skill, `/simplify`, that covers these four concerns together. It runs parallel agents that review the changed code for reuse, quality, efficiency and compliance with `CLAUDE.md`, the shared instructions file that a team keeps at the root of its repository. All four checks happen in one pass.

Priya appends the skill to her prompt, so the review follows the edit:

```
> hey claude make this code change then run /simplify
```

Because `/simplify` comes with the Claude Code CLI, she does not have to write the skill herself.